**Should an agent execute tool calls from a refused response?**

No. Picture an agent that runs every tool call it finds in Claude's output. If the final response of a multi-request turn was refused, those calls have to stay unexecuted, so the agent looks at `stop_reason` before dispatching anything. A value of `refusal` is one of several that demand separate handling once no `available` resumption token remains. The others are `server_timeout`, `pause_turn`, `max_tokens`, `model_context_window_exceeded` and `tool_use`. These rules cover the closing response in Resumable Messages, the beta feature that the `resumption-2026-10-08` header turns on for the Claude API.